Tuesdays and Thursdays after work are for cello practice, yet Owen, an accountant, often spends them asking Claude about spreadsheet formulas. Quiet hours suit this pattern because they add light friction to Claude during specific windows on specific days. In Claude on the web or Claude Desktop, Owen does the following:

1. He goes to Settings > Wellbeing (Settings > Time and focus in the older Settings layout).
2. Under Quiet hours, he clicks the days of the week that should be covered, here Tuesday and Thursday.
3. He chooses the start and end times for those days.

The window applies on the web, Claude Desktop, and Claude Mobile, and he can always continue past it. Quiet hours are in beta on Free, Pro, Max, and Ultra plans.